**Visualizations for major donors in Claude**

Donor-facing visualizations are charts and slides that Claude creates from program data for a nonprofit's major donors. They should emphasize impact narratives, meaning stories of what the programs achieved, and return on investment. Major donors seek this content, whereas grant officers need evaluation data and sustainability metrics. To get the right emphasis, identify major donors as the primary audience before finalizing the visuals and ask Claude to build the presentation around impact and return on investment.